**Our IT team provisions accounts from Microsoft Entra ID, and I'm new to all this. How can I tell in the Compliance API Activity Feed that a change came from there and not from a person?**

Check for `actor.type` equal to `scim_directory_sync_actor`. The Activity Feed uses that type when an identity provider, such as Okta, Microsoft Entra ID, or JumpCloud, pushes a change through SCIM directory sync.

The actor has three key fields: `workos_event_id`, `directory_id`, and `idp_connection_type`. The last one describes the identity provider connection, with values such as `OktaSCIMV2` or `AzureSCIMV2`. It is nullable, so rely on `actor.type` to detect a directory sync change, and make sure your parser accepts `null` for `idp_connection_type`.